**Q: If we adopt Semgrep, I assume our team has to benchmark the LLMs and pick one ourselves?**

No, Semgrep treats that as its own job. In Anthropic's case study, Product Marketing Manager Chushi Li said: "Operating at the application layer, we see model benchmarking and selection as our responsibility—not the customer's." Li added that anyone can request a specific model, but customers generally trust Semgrep to optimize and choose for them on a per-task basis.

The choice comes from Semgrep's own evaluations, which aim to use the best large language model for each security task. Staff Engineer Bence Nagy described the method: "We benchmark models against real-world data, constantly monitor performance across over 1000+ customers and let the results guide us."